**We plan to deliver our Claude Desktop on 3P settings for Claude Platform on AWS from a bootstrap server. Will any of the connection settings need the user's approval?**

Yes, several do. When a bootstrap server supplies the configuration, the keys that require user consent include those behind these fields:

- **Workspace ID** (`inferenceAnthropicAwsWorkspaceId`)
- The **AWS SSO** fields (`inferenceBedrockSsoStartUrl`, `inferenceBedrockSsoRegion`, `inferenceBedrockSsoAccountId`, `inferenceBedrockSsoRoleName`)
- **AWS profile name** (`inferenceBedrockProfile`)
- **AWS config directory** (`inferenceBedrockAwsDir`)
- **AWS CLI path** (`inferenceBedrockAwsCliPath`)
- Both **Helper script** paths (`inferenceCredentialHelper` and `inferenceCredentialHelperWindows`)

All four authentication methods need **Workspace ID**, so a consent-requiring key is involved whether you use AWS sign-in, an AWS profile, an API key or a helper script.